On Thursday morning Amara, a support agent for an invoicing tool, opens a third complaint about missing rows in a download. Each came from a different customer and looked minor alone, but the oldest has now waited past the promised response time.

Anthropic's customer-support plugin has a skill called customer-escalation that treats repetition and delay as reasons to escalate. Its Pattern triggers are the same issue reported by 3 or more customers, a recurring issue that was supposedly fixed, and severity that increases over time. Its Time triggers are an issue open beyond its SLA (service-level agreement), a customer who has waited unreasonably long, and normal support channels that aren't progressing.

Amara's third report meets the Pattern threshold, and the overdue ticket meets a Time trigger. One of the skill's usage examples fits her case:

```
/customer-escalation Data export is missing rows — 3 customers reported this week
```